In Anthropic's claude-tag-plugins Individual Contributor License Agreement v2.2, the term "You" (or "Your") means the copyright owner, or a legal entity authorized by the copyright owner, that is making the agreement with Anthropic. Where a legal entity contributes, that entity is grouped with all other entities that control it, are controlled by it, or are under common control with it, and the group is considered a single Contributor.